**Three PDF problems, one app. What should I reach for?**

*Users re-query the same report, a nightly job chews through a pile of invoices, and I need invoice fields passed to my own functions. All on the Claude API.*

PDF support combines with a different feature for each need:

- **Repeated questions on one report:** prompt caching improves performance for repeated analysis. Add `"cache_control": {"type": "ephemeral"}` to the `document` block.
- **The nightly invoices:** batch processing handles documents at high volume. The Message Batches API, called as `client.messages.batches.create` in the Python SDK, processes many PDFs in one request.
- **Fields for your functions:** tool use has Claude extract specific information from a document for use as tool inputs.